The Zoom classic OAuth scopes `mail:write` and `mail:write:admin` share one set of associated APIs, according to the Zoom plugin's scope reference in anthropics/knowledge-work-plugins. For emails, the set includes creating, sending, updating and deleting. Drafts can be created, updated, sent and deleted, and threads can be updated and deleted. The set also has batch modify and batch delete calls for emails, plus calls that move an email or a thread into or out of the TRASH folder.